A developer at a research consultancy archives Claude's Cowork replies from the log pipeline. She notices that a very long report stops partway, that no reasoning appears anywhere, and that last month's entries contain a placeholder in place of text.

All three follow from how Cowork's OpenTelemetry monitoring (Team and Enterprise plans) fills the `response` attribute of the `assistant_response` event, which requires Claude desktop app 1.17377 or later. The attribute is truncated to 60 KB, so a longer reply is cut. It includes text output only, and thinking content is excluded. When model response capture is disabled, its value is this literal string:

```
<REDACTED>
```

Her parser should treat that string as "capture was off", not as something Claude wrote, and shouldn't assume that a stored reply near 60 KB is complete.